A trace URL for a Claude Managed Agents (beta) session has two parts that vary: the workspace and the session ID. The workspace segment is `default` when the API key belongs to the Default workspace and the workspace's own ID otherwise.

```java
String workspace = "default"; // replace with your workspace ID if the key is not in the Default workspace
System.out.println("Trace: https://platform.claude.com/workspaces/" + workspace + "/agents/sessions/" + session.id());
```

Java code gets the final part from `session.id()`, called on the object that `client.beta().sessions().create(...)` returned.